**The `broker` option of `inferenceFoundryAuthFlow`**

`broker` was added as an option of the `inferenceFoundryAuthFlow` key in Claude Desktop v1.24012.0 on 2026-07-21, for third-party (3P) deployments. It signed in to Azure AI Foundry through the operating system's native account broker on Windows, or through Company Portal on macOS. This let sign-in satisfy Conditional Access policies that require a compliant device. The option was limited to Windows and macOS.